`HookContext` is the context information that the Python Agent SDK (`claude-agent-sdk`) passes to hook callbacks, the functions run on hook events such as `PreToolUse`. It is a `TypedDict` with exactly one field, `signal`, typed `Any | None`. That field is marked as being for future abort signal support.

```python
class HookContext(TypedDict):
    signal: Any | None  # Future: abort signal support
```